Lucas, a QA tester, asks Claude Code to file a bug in his team's tracker. Instead of a confirmation he gets an error, and his instinct is to say "try again":

```text
MCP server "<name>" connection closed before the tool call was answered. The tool may have run: check whether it did before running it again.
```

He should look at the tracker first. The message means a tool call to an HTTP MCP server (a server that supplies tools to Claude) or to a claude.ai connector lost its connection before the server answered. Claude Code therefore can't tell whether the tool ran. The bug may already be filed, and repeating the call could repeat the action and create a second issue.

The first step is to open the service that the tool acts on and check whether the issue or record is there.